**One SSH user per person for `/resume`**

`/resume` in Claude Desktop 6.28899.6 or later lists the Claude Code sessions saved on a Linux or macOS SSH host on Amazon Bedrock, and people who share an SSH user see each other's sessions there. If a user selects a colleague's session, Claude Desktop copies it to that user's device and then writes in the colleague's file. The precaution is to give each person their own SSH user on the host.